**Porting a streamed tool to Go, Java, Ruby, C# or PHP**

When a streamed Claude API tool is rewritten in Go, Java, Ruby, C# or PHP, the switch for immediate, unbuffered input fragments is found on the tool param type. Its spelling follows each SDK's conventions, so look for `EagerInputStreaming`, `.eagerInputStreaming(true)`, `'eagerInputStreaming' => true` or `eager_input_streaming:`. A Ruby class that extends `BaseTool` (beta tool runner) has its own route, the `tool_options` call shown below. The field belongs on user-defined tools only and is not valid on server tools such as `web_search`.

```ruby
tool_options eager_input_streaming: true
```